A data journalist works in Claude Code's fullscreen mode on a laptop with a sensitive trackpad. Her palm keeps brushing it, and she wants stray clicks to stop registering. She still wants to scroll back through long output.

The answer is an environment variable added in Claude Code 2.1.195, `CLAUDE_CODE_DISABLE_MOUSE_CLICKS`. It disables mouse click, drag and hover in fullscreen mode and leaves wheel scroll working.

Clicks matter in that mode because Claude Code 2.1.187 added mouse click support to select menus in fullscreen mode, including permission prompts, `/model` and `/config`. From that release, those menus respond to the mouse. With the 2.1.195 variable set, she turns off clicking, dragging and hovering while she keeps using the wheel to move through the session.